`BetaAdvisorTool20260301` is the Claude C# SDK type for the advisor tool. The advisor tool is a beta feature, which determines the client path: requests that include it are sent through `client.Beta.Messages.*`. That path takes its types from the `Anthropic.Models.Beta.Messages` namespace, including that namespace's own `MessageCreateParams`, which shares its name with the non-beta class in `Anthropic.Models.Messages`.